**Q: If I connect Clay or Apollo, lead-triage will check with me before spending credits on enrichment, right?**

Right. Enrichment is metered and each row spends credits, so the lead-triage skill in Anthropic's small-business plugin tells Claude to state how many leads need enriching and ask the owner once. Its example wording is: "32 leads have no company on file. Enriching them from their email domains costs roughly 32 credits in Clay. Go ahead?"

Enrichment runs only on a yes, and that yes covers the current run. On a no, or when no lead-data connector is connected, the flat-score ladder applies. That ladder is the skill's fallback ordering by HubSpot fields such as `hs_lead_status` and `hs_is_unworked`, used when scores fail to separate leads.